**Q: My customer would like transcripts in one bucket and everything else in another. Since the attach request has two storage fields, I figured I could split them when enabling EFS on their linked workspace from our Go service.**

Two fields don't mean two buckets here. In the request that attaches a customer's bucket to an already linked workspace for Enterprise Frontier Safeguards (EFS), `transcripts_storage` has to be set to the same bucket as `safeguards_storage`. In the Go SDK the fields are spelled `TranscriptsStorage` and `SafeguardsStorage`, and the C# SDK uses those same spellings. Java and PHP start them with a lowercase letter: `transcriptsStorage` and `safeguardsStorage`. That same request must also turn off Anthropic Human Review.